Which sign-in tokens should count? A developer at a landscaping firm asks this while connecting a crew-scheduling app to a self-hosted Claude Managed Agents server. The app already holds tokens, but it also forwards them to an outside mapping vendor.

Two required fields link a token to an `auth.issuers` entry. `issuer_url` must be written exactly as the `iss` claim of the tokens, and `audiences` lists the values that the `aud` claim can carry.

```yaml
auth:
  issuers:
    - name: crew-idp
      issuer_url: https://id.example.com
      audiences: [agents-server]
      roles:
        - group: dispatch
          role: user
```

Listing the app's client ID in `audiences` would admit the tokens that the app already holds. The server accepts such a token from anyone who holds one, though, so this is appropriate only when the tokens go nowhere else. Since the mapping vendor receives them, the client ID stays off the list.